Cloud Audit Logs sorts every API route of Claude Models on Google Cloud (Anthropic managed) into one of two log types. Data Access logs take most routes: messages, batches, files, skills, models, and Claude Managed Agents resources such as credential vaults. They are off by default. Admin Activity logs are always on, and they take the encryption key routes along with some other organization-level routes that aren't listed on the IAM permissions page.